An engineering director at a logistics software company has paid for an AI coding assistant for her developers, and her finance partner wants to know whether the teams are shipping any faster because of it. Until now she has had only anecdotes.

On January 29, 2026, Anthropic introduced contribution metrics in Claude Code, available in public beta, to answer this kind of question. The feature lets engineering teams measure how Claude Code affects their velocity, meaning the pace at which they deliver work. It does so by tracking two things: pull requests (PRs, proposed code changes submitted for merging) shipped with Claude's help, and code committed with Claude's help.

With contribution metrics, the director can show counts of PRs and committed code that involved Claude Code. She should mention that the feature launched as a public beta.